**Wedding seating charts that need rules, a template and a checker**

A developer at an event planning company has three loose pieces for building seating charts: a page of written rules, a blank chart template and a small script that flags double-booked guests. Her app stitches them into a request to `claude-sonnet-5-5` by hand whenever a planner seems to be asking about seating.

Agent Skills on Claude Platform bundle those pieces into one unit. A Skill is a modular capability that extends Claude's functionality, and it packages instructions, metadata and optional resources such as scripts and templates. Her rules become the instructions, a name and description become the metadata, and the template and checker script ship as resources. Once the Skill is available in the environment, Claude uses it automatically when a request is relevant to it, so the hand stitching can go.